Failure counting in Anthropic's subagent coding benchmark on Claude Managed Agents explains part, though not all, of the pass-rate loss for Claude Opus 5.5 with Claude Haiku 5.5 subagents. The evaluation voided an attempt when it could not confirm that its safety checks saw every step, and a voided attempt counted as a failure. Only subagent configurations were affected: 72 of 2,010 attempts with the delegation prompt. Leaving out safety-stopped and voided attempts on both sides, that configuration passed 1.7 points fewer than Claude Opus 5.5 alone at `medium` (4.4 fewer to 1.1 more), not 4.2 fewer.